**Shift handover: one CA fingerprint still unmatched on our Claude Enterprise MCP tunnel**

**State at end of shift**

The Owner revoked the tunnel's setup token this afternoon. Revoking a setup token doesn't take away a CA that it added, so we compared CA fingerprints from our installs with **Certificates** on the tunnel's page in claude.ai. One listed CA matches nothing that we printed.

**Coverage so far**

The check has to include every install of the tunnel, running or not, and installs that share a cluster or host each count separately.

| Install | How it's identified | Fingerprint |
| --- | --- | --- |
| Helm install on the main cluster | Its own name and cluster context | Printed, matches |
| Docker Compose on `vm-a` | Its deployment directory | Printed |
| Added host `vm-b` | Uses the CA of its first host, `vm-a` | Same as `vm-a` |
| Stopped Docker Compose install, also on `vm-a` | Its own deployment directory | **Not printed yet** |

We have a forward proxy. Its CA isn't expected among these, so don't look for it.

**Next actions**

1. Print the stopped install's fingerprint from its own directory and ask the Owner to compare again.
2. If nobody can account for the listed CA, work with the Owner through the procedure for revoking an unused certificate. It starts by ruling out an old CA that an install still serves.
3. If the CA remains unexplained after that check, also start the response to a compromised MCP tunnel. Do this even if the Owner has already revoked the CA.